**Q: I saved an auto-compact size to my claude.ai account, but my scheduled cloud task in Claude Code doesn't follow it. Shouldn't it apply everywhere?**

The account-saved size doesn't reach every session type. Cloud scheduled tasks, project threads and self-hosted sessions don't use it, which explains what you're seeing.

Most cloud sessions that you start yourself, for example from claude.ai/code, do use the size you saved with `/autocompact` to decide when to compact. Even there it can be overridden. A window set in the repository's `.claude/settings.json` replaces it, and so does the cloud environment's `CLAUDE_CODE_AUTO_COMPACT_WINDOW` variable. Check those two places if an ordinary cloud session ignores your saved size.